Financial research, investment analysis and the building of data-driven workflows are the uses for which one Claude marketplace plugin calls itself ideal. Its listing describes the public company data behind such workflows as institutional-grade, and it asserts that reliability and timeliness are best-in-class. The plugin making these claims about itself on claude.com is Quartr.